A Python developer at an asset manager has to build a service that gives different teams different tools inside the Claude for Office add-in, and he would rather begin from working code than a blank file. What he is building is a bootstrap endpoint: an HTTPS GET handler that the add-in calls at startup and that returns per-user JSON.

The `/claude-for-msft-365-install:bootstrap` command, part of the claude-for-msft-365-install plugin in anthropics/financial-services, points to a runnable reference at `examples/python-bootstrap/`. It is written in Python with FastAPI and includes RBAC (role-based access control) for two response keys, `skills` and `mcp_servers`. The command tells Claude to direct people there if they want something to copy. For someone who wants a handler built instead, it tells Claude to write one.